`MEETING_FAIL_PASSWORD_ERR` in the Zoom Windows Meeting SDK means that the meeting password was wrong or that none was provided, according to the Zoom plugin's quick reference. `MEETING_FAIL_MEETING_NOT_EXIST` signals an invalid meeting number, which should be checked for 10-11 digits. The same table covers receiving no video frames: call `StartRawRecording()` and `Subscribe()` after joining. The guide's quick test does this:

```cpp
// After successfully joining meeting
IMeetingRecordingController* recordingCtrl = meetingService->GetMeetingRecordingController();
recordingCtrl->StartRawRecording();

IZoomSDKVideoSource* videoSource = rawDataHelper->GetRawdataVideoSourceHelper();
videoSource->subscribe(userId, Raw_Video_On);
```